**"were not applied to this review: branch protection could not be confirmed". The root REVIEW.md still counts, right?**

No. When the **Claude Code Review** check run on your pull request carries that message, Claude Code's Code Review skipped every `REVIEW.md` in the repository, the root file as well as any in subdirectories. `REVIEW.md` is where a repository keeps its review instructions, so none of those instructions applied to this review.

You may be thinking of a different message, the one saying the review applied `REVIEW.md` "from its default branch, which is not protected against direct pushes." In that case the review read the root file only. With "branch protection could not be confirmed", no `REVIEW.md` was used at all.